# Questions about Claude Code's subprocess initialization timeout

This timeout occurs when the VS Code extension or an Agent SDK application launches Claude Code and stops it for not reporting readiness in time.

**My message says `Subprocess initialization did not complete within 60000ms — check authentication and network connectivity`. What should I do?**
Update the extension or the SDK. That text, shown at the default limit, belongs to versions before VS Code extension v2.1.304 and TypeScript Agent SDK v0.3.304. In those versions, all time spent in hooks counted toward the limit.

**How do I try again in VS Code?**
Sending a message is the retry. The exception is an error raised while you were signing in, where you select the sign-in method once more.

**Where can I see the point that startup reached?**
In the extension's logs. The Command Palette entry **Claude Code: Show Logs** opens them, and so does **Show logs** under the error in a conversation. Before extension v2.1.334, that link was **View output logs**.

**What belongs in a bug report?**
Include the log entries near the line containing `Subprocess initialization`.

**My Agent SDK application calls `startup()`. Should I set `initializeTimeoutMs`?**
Either choice can work. If you set it, pick a value that covers the whole start. If you leave it unset, hook time that Claude Code reports is excluded from the limit, up to 10 minutes of it.